**Quick check: the ONLYOFFICE Developer Tools plugin comes with eight skills, right?**

Yes, its Claude marketplace listing shows eight. Three have names beginning with `apps-`: `apps-embed-sdk`, `apps-plugin-sdk` and `apps-ui-kit`. Another three concern the document editor: `doceditor`, `doceditor-integration` and `doceditor-plugins`. The last two wrap ONLYOFFICE Docs APIs: `web-builder` for the Document Builder API and `web-converter` for the Conversion API. Eight is the count under "What's included" on the marketplace page, and the plugin's README is the place that lists the skills ONLYOFFICE Developer Tools currently ships.